**If my spawn script forgets to pass the session secret, does a self-hosted Claude Managed Agents session just carry on with no memory?**

No. With memory support enabled on the `EnvironmentWorker` (the SDK worker that runs tools in your sandbox), a work item lacking a `secret` fails when its session has memory stores attached. The worker needs that per-session credential to download the stores, and it doesn't fall back to a run without memory.

The log shows `the work item carried no sessions token`, or `ErrSessionMemoryNoToken` in Go. With `ant beta:worker poll --on-work`, the secret isn't set for your spawn script, so read it from the work-item JSON on stdin and forward the variable into the container:

```bash
ANTHROPIC_WORK_SECRET="$(jq -r '.secret // empty')"
export ANTHROPIC_WORK_SECRET
```